Keeping personal Claude Code settings out of commits is usually automatic. A hand-made `.claude/settings.local.json` that Claude Code has never written to is the case that needs your action: list it in `.gitignore` on your own. Otherwise Claude Code handles it on its first write of the file in a git repository that isn't ignoring it already, and the protection covers all your repositories, since the entry goes in your global git excludes file:

```
**/.claude/settings.local.json
```